**Two automatic retries feels thin for our overnight job in .NET. Which property bumps that up?**

`MaxRetries`. The Anthropic C# SDK defaults to two retries (three attempts in all), and this property sets a different number. If the job has its own client, configure it at construction:

```csharp
using Anthropic;

AnthropicClient client = new() { MaxRetries = 3 };
```

If the job borrows a client that other code also uses, scope the change to a single method call:

```csharp
var message = await client
    .WithOptions(options =>
        options with { MaxRetries = 3 }
    )
    .Messages.Create(parameters);
```

In the second snippet, `parameters` is a `MessageCreateParams`. `WithOptions` reuses the same connection and thread pools and doesn't alter the original client, so other Claude API calls keep their retry count.